**Q: Session is `running`. Need to change its tools now. How?**

Stop it first. Claude Managed Agents (beta, header `managed-agents-2026-04-01`) accepts an update to a session's agent configuration only when the session is `idle`. The sequence is:

1. Send a `user.interrupt` event on its own, with no other events alongside it.
2. Wait for the session's status to become `idle`.
3. Send the update to `agent.tools` or `agent.mcp_servers`.

Check two things before you interrupt. If the agent is waiting on async tools, the interrupt ends the work that it's waiting for. And if a workflow run is open, the update returns a 400 error even after the interrupt, because interrupting doesn't end a run.